An insurance broker's quoting assistant resends one long product catalog with every question, and relies on prompt caching so that repeats are billed as cache reads. Comparing four candidate models, an analyst divides each input price by ten to price those reads. Three of her four results are wrong.

Cache reads have no single rate across Claude models. The usual rate is 10% of the base input price, and Claude Fable 5 follows it. Claude Opus 5.6, Opus 5.5, Sonnet 5.6 and Sonnet 5.5 charge 5%. Claude Fable 5.2, Mythos 5.2, Fable 5.1 and Mythos 5.1 charge 2.5%.

| Model | Input per million tokens | Rate | Cache read |
| :-- | :-- | :-- | :-- |
| Claude Fable 5 | $10 | 10% | $1 |
| Claude Fable 5.2 | $8 | 2.5% | $0.20 |
| Claude Opus 5.6 | $4 | 5% | $0.20 |
| Claude Sonnet 5.6 | $2 | 5% | $0.10 |